A developer at an eyewear brand and a friend at a ferry operator compare notes. Both can't add a repository for Claude to use from Slack, yet one gets `403` and the other `503`.

Both use the Claude Tag API, in beta for Claude Enterprise organizations only, and both hit an organization-level condition on adding to a Claude Tag Bundle. The affected operations are adding a repository or plugin, and adding or updating a credential or domain entry.

The `403`, with code `remote_sessions_not_enabled`, means the organization isn't enabled to run Claude's sessions in the cloud. A `503` that doesn't clear can mean the organization stores data outside the US, because such an organization gets `503` whenever it tries these operations.

Each developer should contact the Anthropic account team. The first asks what the organization can change. The second stops retrying and asks whether its data is stored outside the US.